Access to Enterprise Frontier Safeguards (EFS), a beta feature, has two conditions on Claude Models on Google Cloud (Anthropic managed). The organization must accept the terms, and Anthropic must hold a record that the organization doesn't process protected health information (PHI). Creating that record rules out HIPAA readiness for the organization. When Anthropic's Verification Portal asks about PHI, follow its prompts. When the portal asks nothing about PHI, ask your Anthropic account team to add the record.